**File uploads in Claude for iOS and Claude for Android**

Claude for iOS and Claude for Android both start an upload from the "+" button. Tapping it offers three choices: "Camera," "Photos," or "Files." On Claude for iOS, some versions label the third choice "Add files" instead of "Files." On Claude for Android, the options read "Camera," "Photos," and "Files."